# Review: a proposed content capture plan for Cowork monitoring

A colleague drafted a plan for the OpenTelemetry (OTel) events that Cowork exports on an Enterprise plan. Content capture settings choose which content those events carry in addition to metadata. Each line of the draft is quoted below with a review comment.

> "There are three categories: `userPrompts`, `assistantResponses`, and `toolDetails`."

The descriptions elsewhere in the draft are right: user prompt text, model response text, and tool call arguments with related details. The count is wrong. Cowork has five content capture categories, and these are three of them.

> "We capture `userPrompts` only, so events hold questions but no answers."

This fails on Claude Desktop version 1.17377 or later. There, an event that carries user prompt text carries model response text too by default, whether or not content capture includes `assistantResponses`.

> "`toolDetails` only adds tool arguments."

It covers more. The arguments appear in `tool_input` and `tool_parameters` and can be shell commands, file paths, URLs, or search patterns. The category also covers `error` on the tool result event, which holds the text of a failed tool's error message, and `classifier_category` on the tool decision event, which holds the built-in rule that the Auto mode classifier names when it blocks a call.

> "Setting `otlpContentCapture` to `[]` removes all paths."

The folders that a user connects to a task are reported in `workspace.host_paths`, which is metadata. Neither content capture setting governs that attribute, and events keep it when the key is `[]`. If folder names can be sensitive, filter or redact the attribute in the telemetry backend.